**What does the retriever gain from contextual retrieval?**

*My RAG index already has the full text of every chunk. What does an extra snippet from Claude tell it that it doesn't know?*

A plain chunk shows the retrieval system only what that chunk contains. In contextual retrieval, Claude writes a short snippet situating each chunk within its source document, and the snippet is stored together with the chunk. The retriever then has two more kinds of information to work with: how the chunk fits into the larger structure of the document, and how it relates to other sections. A passage on software stability issues, for example, can arrive labeled as Section 2 of an annual research review that follows Methodology and precedes Financial Analysis.